**Start to finish, what's the order of steps if I begin an agent in the Claude Console and end up running it from my app?**

There are three stages for Claude Managed Agents (beta):

1. **Configure.** Use the Console's visual builder to set the model and system prompt, MCP servers, tools and skills.
2. **Test.** Start a test session with the inline session runner, send messages, and watch the event stream to see whether the agent does what you expect.
3. **Connect.** Once it works, copy the agent ID and the environment ID from the Console, then reference both in your code when you create sessions.

Both IDs matter in the last stage. In the Python SDK they go to `client.beta.sessions.create(...)` as `agent` and `environment_id`.